Whatever a profile's link status is, a back end in the Claude Platform OAuth linked billing beta can inspect the individual connections between that user profile and its app. The response to `GET /v1/user_profiles/{id}`, called with the app's client ID in `oauth_app_id`, includes as many as 100 of them. Before treating the result as the full set, check whether `truncated` is set, which means some entries might be missing. The list itself is the field `oauth_connections.data`.